**Is it `members` or `users`?**

*Python SDK, Admin API. Tried guessing `client.beta.organization.members` for the people in our Anthropic org. What's the right name?*

The name is `users`. In the Claude Admin API, an organization's members live at `/v1/organizations/users`, and the accessor `client.beta.organization.users` has three methods: `list`, `update` and `remove`.

```python
for member in client.beta.organization.users.list(limit=10):
    print(member)
```

In Python, `limit` sets the page size and the iterator fetches further pages by itself. The `ant` CLI has the same three verbs as `ant beta:organization:users list`, `update` and `remove`, but on this list `--limit` caps the number of results. The word `members` does appear one level down, in `client.beta.organization.workspaces.members`, which covers membership of a single workspace. The accessors ship in SDK releases from August 26, 2026 on.